# Change plan: disabling a customer-managed key while a transcript export is scheduled

**Change.** An organization's customer-managed encryption key will be disabled for a weekend. A nightly job reads that organization's local session transcripts (from sessions run on users' machines) through the Compliance API.

**Expected effect.** `GET /v1/compliance/apps/sessions/local/{session_id}/messages` will return a 503 for every page containing content the key cannot decrypt:

```text
Captured content is temporarily unavailable. Try again shortly.
```

The wording suggests a short outage, but the error will continue the whole time the key is unusable. Revoking or destroying the key, or losing the ability to reach it, has the same result.

**Recognizing it.** The type is `overloaded_error`, which three other local session 503s share: index unavailable, retention overrides that cannot be evaluated, and unreadable session tags. The job has to read the message to tell the four apart. Even then the text never names the key, it matches the ordinary transient version exactly, and the content is not reported as `not_captured`. Only recurrence for this one organization points to the key.

**Not affected.** Session metadata in all organizations, and transcripts in other linked organizations.

**During the window.**
1. Once the error keeps recurring, treat it as persistent and stop walking this organization's transcripts.
2. Confirm the key's status in the key management service.
3. Let the rest of the export run.

**After the key is usable again.** Begin each interrupted session's walk from the start, with no `page` parameter. A messages cursor expires 24 hours after its walk's first page, so one saved on Friday night is no longer valid on Monday.